**Q: What does `principal` mean on the API key objects from Claude's Admin API? Some say `user_actor`, some `service_account_actor`, and a few are null.**

`principal` names the identity that the key acts as, and its shape reveals the key type. There are three possibilities:

- A personal key shows `{"type": "user_actor", "user_id": "user_..."}`, pointing to the user it acts as.
- A service account key shows `{"type": "service_account_actor", "service_account_id": "svac_..."}`. A service account is a non-human identity.
- A workspace key shows `null`.

So the null entries in your output are workspace keys, not broken records. Keep `principal` distinct from the neighboring `scope` field: `principal` answers whom the key acts as, while `scope` answers where the key can work, either in one workspace or across the organization.